`enabled` and `defer_loading` are the two settings that each member tool of Claude's computer use toolset (`computer_toolset_20260801`) accepts. Both go under `configs`, an object keyed by member name. `enabled` defaults to `true` for all 17 members. `defer_loading` exists for tool search and defaults to `false`. A member that doesn't appear in `configs` keeps both defaults, so in this entry only `hold_key` changes:

```json
{
  "type": "computer_toolset_20260801",
  "configs": {
    "hold_key": { "enabled": false }
  }
}
```